**Questions from a first run of the Claude async tool tutorial program (Python)**

The program sends requests to `claude-opus-5-6` through the Messages API. It runs a slow stand-in tool, `run_tests`, in the background and declares a `wait` tool of type `wait_20261101`, which Claude can call to pause until a result arrives.

*Why was there no `wait` call in my run?*
In a typical run of this program, `claude-opus-5-6` calls `run_tests` and then waits in one of two ways: it calls `wait`, or it ends its turn. It might first say that the tests are running. Both paths are normal, and the loop supports both.

*The stop reason was `end_turn`. Why didn't the program exit?*
A call was still running. An async tool loop has to keep going in that state, so the program waits for the call to finish and sends the late result, which is the final result of a call that was first answered as running.

*Why does the report come after a pause?*
The stand-in sleeps for 10 seconds.

*What does `Claude stopped early: max_tokens` mean?*
This check in the loop prints it:

```python
if response.stop_reason not in ("tool_use", "end_turn"):
    print(f"Claude stopped early: {response.stop_reason}")
    return
```

The request sets `max_tokens=1024`. Raise that value in the loop and run the program again.

*Can I pick the conversation up tomorrow?*
Not with the program as written, because it discards `messages` on exit. Add a save step directly after the cleanup code that ends the running calls with `failed` results. Run that step whether the loop succeeded or failed.